**Stripe Connect platform accounts in month-end-prep**

Stripe Connect gets a warning in the settlements reference of the month-end-prep skill, part of Anthropic's Small Business plugin. If the user runs a platform on Stripe Connect, individual transfer payouts may look unusual. The reference tells Claude to ask the user to confirm their Stripe account type when payout patterns don't match expectations.